**When the customer is the one to ask**

Your customer is the right source of news if their Enterprise Frontier Safeguards (EFS) status stays blank and they applied to Anthropic directly. Looking for a mark or adding one doesn't apply, because such customers have none. Before asking, fetch their individual user profile from the Claude API once more, omitting betas whose names start with `user-profiles-`. Until Anthropic grants approval, an empty `programs.efs` (`Programs.Efs` in C# and Go) is possible.